**Q: New to this. What does `ant auth login` actually do, and does it only log in the command-line tool?**

It covers more than the command-line tool. Running the command from Anthropic's `ant` CLI launches your browser so that you can sign in:

```bash
ant auth login
```

When that finishes, the credentials are picked up automatically by the `ant` CLI and by the Claude SDK, so your SDK code benefits from the same sign-in.

One exception is worth remembering. The automatic use of those credentials applies only while the `ANTHROPIC_API_KEY` environment variable is not set. If you want the SDK and the CLI to use your browser sign-in, check that the variable isn't set in the environment where they run.